**Q: Who's in this workspace and with what role? I've been reading `role` from the organization's user list in the Claude Admin API, but that doesn't mention workspaces.**

The `role` on `client.organization.users.list` is the organization-level role, such as `developer` or `billing`. Access to a particular workspace has its own list in the Python SDK. Pass the workspace's `wrkspc_...` ID as the first argument and iterate:

```python
import anthropic

client = anthropic.Anthropic()

members = client.organization.workspaces.members.list(
    "wrkspc_01JwQvzr7rXLA5AGx3HKfFUJ", limit=10
)
for member in members:
    print(f"{member.user_id}: {member.workspace_role}")
```

Each member's `user_id` says who has access, and `workspace_role` says at what level, for example `workspace_developer` or `workspace_admin`. The loop fetches more pages automatically, so `limit=10` sets the page size and the output covers the whole workspace.